On match days, a football club's ticket-office staff keep their agents busy for hours. A queue-summary agent set for every five minutes then starts late, and fewer summaries appear than the clock suggests.

This is how a self-hosted Claude Managed Agents server treats a scheduled deployment (an agent run at set times) when every server is busy. The run waits up to 30 minutes so that people's messages go first, and then it starts. A schedule that comes due several times during that wait runs once, so several five-minute slots can collapse into a single summary.

If busy servers often delay runs, add a server or raise `scheduler.max_concurrent_turns`. To see which runs were skipped, search the server's log for `skipped a deployment's scheduled runs`.